Nadia manages laptops for an architecture practice whose LLM gateway enforces a monthly budget. The architects tell her they would notice a spending reminder best if it sat right where they type in Claude Desktop.

A status line suits that request. It is a line of the administrator's own that appears above the message box. Nadia installs a program on each user's device and sets it up as the status line. Claude Desktop runs that program and shows the line it prints, so the wording is whatever Nadia's program outputs, such as a reminder that the budget is running low.

Claude Desktop offers one other place for a custom warning before a spend limit. The `banner` configuration key shows a one-line notice across the top of the app window. Nadia picks the status line because of its position above the message box.